An operations dashboard for a concert ticket chatbot has a single red counter labeled "Claude failures." During on-sale mornings the counter jumps, and the team can't tell whether they sent too many requests or the service was overloaded. The Java developer has been reading exception text by eye to sort them.

The Claude Java SDK classifies these errors in code. `AnthropicServiceException`, from `com.anthropic.errors`, exposes `.errorType()`, which returns `Optional<ErrorType>`. Its values include `RATE_LIMIT_ERROR` and `OVERLOADED_ERROR`, the two cases the team wants apart. Because the result is an Optional, read it with `.ifPresent(...)`.

```java
try {
    client.messages().create(params);
} catch (AnthropicServiceException e) {
    e.errorType().ifPresent(type ->
        System.out.println("Error type: " + type)  // RATE_LIMIT_ERROR, OVERLOADED_ERROR, etc.
    );
}
```

Recording `type` lets the dashboard keep one counter per kind of Claude API error.